A support team lead named Rashid receives a report from his developer showing numbers next to Claude's test replies: several 10s, a 4, and a 1. He isn't sure whether 4 is a passing mark or whether low numbers are the good ones.

The numbers come from a grader, the part of a prompt evaluation workflow that scores the quality of each response from Claude. The Claude Academy course on Claude with Amazon Bedrock describes the typical 1-10 scale with these reference points:

- 10 is a perfect answer with no room for improvement.
- 4 means there is definitely room for improvement.
- 1 is a poor or incorrect response.

Higher is better, so on this typical scale Rashid's 10s need no work, the 4 marks a reply that should be improved, and the 1 flags a poor or wrong answer. The next move is to revise the prompt and rerun the evaluation.